**What's the command-center page that comes out of the supplier-quote-request skill in the Claude for Manufacturing plugin, and does it get published somewhere automatically?**

It is the Supply Chain command-center page, and it holds the sourcing signal and the RFQ package. Nothing is published for you: the skill produces the page as an artifact that you place yourself, with nothing written to a system. The page closes Chain 5, the plugin's chain in which an approved supplier-caused flag can trigger this skill. The Quality-side page of that chain belongs to the `root-cause-capa` skill, so a single run yields two pages meant for separate audiences. The skill refers to `shared/command-center.md` for this page.